# Worked example: revising an announcement with Claude Cowork

Priya wants Claude Cowork to revise a draft product announcement using her team's notes. She has not run this workflow before.

**Choosing the folder.** She decides this first, because the folder she points Claude at defines what Claude can read, write and, with her confirmation, delete. No other safety choice in Cowork has as much leverage.

**Working on copies.** Since the workflow is new, she duplicates the draft and the notes and runs the first attempt against the duplicates. The live folder comes into use only after she has watched the workflow behave.

**Fixing her verbs.** Her first wording was "Update the file and cut the roadmap section." Both verbs are open to two readings: "update" may mean rewrite or add to, and "cut" may mean remove from view or delete from the file. A wrong guess on her live files could be irrecoverable, so she spells out her intent:

```text
Add a new appendix; don't rewrite the existing sections.
For the roadmap section: Remove the section from the draft, but keep the file.
```

**Reading the plan.** Once the task starts, Claude sets out its intended steps in the progress tab. Priya skims them to see whether the plan is sensible, whether the order is right and whether the sources are correct. The plan draws on an older set of notes, so she redirects Claude to the current ones.

**Shipping it herself.** Posting a public announcement is something she wouldn't trust even a smart, quick colleague to do unsupervised, which puts it outside what Cowork should carry out. Claude prepares the text, and Priya posts it.